**New to this, sorry. After two skills are compared in skill-creator, does anything tell me what to change, and what does that advice look like?**

Look at `improvement_suggestions` in `analysis.json`, the file produced by the post-hoc analyzer in the skill-creator plugin (anthropics/claude-plugins-official). It is an array of objects with four fields apiece: `priority`, with a value such as "high"; `category`, with a value such as "instructions"; `suggestion`, the proposed change; and `expected_impact`, what the change should accomplish. The schema's sample proposes swapping a vague instruction for explicit steps in order to eliminate ambiguity:

```json
{
  "improvement_suggestions": [
    {
      "priority": "high",
      "category": "instructions",
      "suggestion": "Replace 'process the document appropriately' with explicit steps",
      "expected_impact": "Would eliminate ambiguity that caused inconsistent behavior"
    }
  ]
}
```